**Which plugin actions your rules still control**

When Claude invokes a tool from a plugin's MCP server, or issues a Bash command that launches a program from the plugin's `bin/` folder, Claude is making a tool call. That classification is what brings these actions under your Claude Code permission rules. Note the boundary for MCP: the call to the tool is subject to the rules, whereas the MCP server itself is started or connected by Claude Code and runs outside the sandbox.